At most 31 daily buckets, 168 hourly buckets or 1,440 one-minute buckets are allowed when a Claude Console organization requests usage from the legacy Usage and Cost API. The defaults are lower: 7 for `1d`, 24 for `1h` and 60 for `1m`. Which pair of numbers applies depends on the `bucket_width` value, the aggregation interval, sent to `/v1/organizations/usage_report/messages`.